A farmers' market vendor assistant goes quiet every winter. Its developer reasons that switching off the encryption key in November will freeze everything in the Claude workspace, including the countdown on how long data is kept, until he switches it back on in April.

The countdown doesn't freeze. With customer-managed encryption keys (CMEK), disabling the key in your key management service (KMS) stops access, but it doesn't pause data retention periods. They keep running for the whole time the key is disabled.

Re-enabling the key, or restoring Anthropic's access to it, does bring back access to the data the key protects. It doesn't give back the elapsed time, so five disabled months count as five months of the retention period. He should compare the length of the planned shutdown with the workspace's retention period before disabling, rather than use the disabled key to preserve data.